# Case study: a subagent's thread ends while its prompt is open

A user is looking at an approval prompt in a Claude Managed Agents client built on Anthropic's TypeScript reference custom tool loop. The call came from a subagent, and the server closes it.

The loop had stored the call in `calls`, one map for `agent.custom_tool_use`, `agent.tool_use` and `agent.mcp_tool_use` events. Its value type joins `BetaManagedAgentsAgentCustomToolUseEvent`, `BetaManagedAgentsAgentToolUseEvent` and `BetaManagedAgentsAgentMCPToolUseEvent` from `Anthropic.Beta.Sessions`. Of the six fields that the loop reads (`id`, `type`, `name`, `input`, `evaluated_permission`, `session_thread_id`), the last matters here.

When the server closes a subagent's call, the stream can show nothing but the thread's status. The loop handles that case as follows:

```typescript
case "session.thread_status_idle":
  if (event.stop_reason.type !== "requires_action") dropThread(event.session_thread_id);
  break;
case "session.thread_status_terminated":
  dropThread(event.session_thread_id);
  break;
case "session.status_idle":
  done = event.stop_reason.type !== "requires_action";
  if (done) calls.clear();
  break;
```

`dropThread` deletes only the calls with that `session_thread_id`. The session-level idle event is broader: any stop reason other than `"requires_action"` ends the turn and clears all calls.

With the call gone, its approval step is no longer needed. Each step owns an `AbortController`, keyed `${step.name} ${call.id}`, and the loop aborts this one. The signal was passed to `approvedByUser(call.name, call.input, signal)`, just as it goes to `callTool(call.name, call.input, signal)`, to `events.send` and to the sleep between send retries. The developer writes those first two functions, and both should stop on abort. An error from an aborted task is ignored, while an error from any other task triggers `process.exit(1)`. Remaining tasks are aborted when the loop ends.

Other events affect the same variables. `session.status_terminated` and `session.deleted` clear the pending calls. `session.status_running`, `user.message` and `user.define_outcome` set `done = false`, so a turn that finished earlier in the replayed history doesn't stop the loop.